**Who can add code, and can your organization add plugins at all?**

Two questions belong in the plan of any team that wants Claude to load its workflows in Slack from an automated system. One concerns access, since a key holding only the `write:claude_tag` scope can add a plugin and thereby add code to Claude's sessions, which is why its holders should be few. The other concerns eligibility, since adding plugins isn't possible for some organizations, among them ones storing data outside the US. Both considerations apply to managing a Claude Tag Bundle's plugins through the Claude Tag API, a beta for Claude Enterprise organizations only.